# Four stakeholder requests about an eval report, triaged

An eval of a Claude app was built with the claude-api skill, and only the lite builder (`build-report-lite.mjs`) is on disk. These requests arrived after the first run.

**"Send me the results file."** The thing to send is the built `report.html`. Raw JSON is never the deliverable, and neither is an HTML index written by hand. Had the machine lacked both `node` and `bun`, the substitute would have been a markdown table computed from `results.jsonl` together with the trace file paths.

**"I can't see the generated pages in the report."** That is expected, since the lite report renders no artifacts. It links each trace, and the `ref` on an attachment there is the path to open. Because `ref` values are kept relative to the flow root (`.claude/hillclimb/<flow>/`) under either builder, the files are found from that directory.

**"Would the full viewer show the slide decks?"** It would not preview them. A pptx or docx is a `file` attachment and becomes a download chip. Size also matters: the full viewer inlines paths under about 2 MB into `report.html`, and larger ones stay download links.

**"Can I get a chart of scores by variant?"** Yes, because it was asked for. The lite report has no charts, so the chart is built as an extra page next to `report.html`, which remains the deliverable. An on-page diff or a dashboard is handled the same way. The "Pages beyond `report.html`" section of the skill's `shared/evals/report/SCHEMA.md` governs such pages, and they are not offered unprompted.